An internal IT helpdesk bot on Claude Sonnet 5.5 sends all production traffic through a company gateway. Its developer ran a wiring test from a laptop straight to the Claude API, saw it pass, and assumed production behaves the same way.

The test was the `--self-test` of `drop_block_probe.py`, which confirms that the preserved-thinking check (matching each `thinking` block to the conversation before it) runs and reports on a request. It depends on the `thinking-binding-controls-2026-08-01` beta value arriving. A gateway or proxy sitting between the harness, meaning the code that builds requests, and the API can strip the `anthropic-beta` header or the `block_binding` field. A direct run never meets that layer.

The developer should repeat the self-test through the same path production uses. If the edited replay then shows no drop, the probe prints `NOT WIRED`.